**Two index numbers in one streamed citation event**

A parser for Claude API streams with citations enabled meets two numbers that are easy to confuse. One tells which content block of the answer the citation attaches to, and the other tells which input document was quoted. The first is the event-level `index`. The second is `document_index`, stored with `type` and `cited_text` in the citation object. To reach that object in a `citations_delta` event, read `delta` and then the singular key `citation`, not `citations`.

```python
# event: the parsed JSON of a citations_delta event
block_position = event["index"]
citation = event["delta"]["citation"]
cited_document = citation["document_index"]
```